**Reusing an organization pattern for one Slack workspace**

An Owner may want a Claude Tag bundle granted in just one workspace's channels, using a name pattern the whole organization already has. Opening that workspace's page and attaching the bundle to the pattern in its **Auto-join channels** table achieves this, and the resulting rule reaches no further than that workspace's matching channels. Editing the pattern's text requires going to the **Slack** page. In the workspace's table, these organization-level patterns carry the label **Org-wide**.